Diego maintains a popular open-source Model Context Protocol (MCP) server for calendar tools, and he worries that a stranger could list a lookalike under his project's name in the public catalog. He wants to know how a publisher proves who they are and what happens to bad entries. In the official MCP Registry, these questions come under publishing and trust, an area in the scope of the MCP Registry Working Group. The authentication flows are GitHub OAuth, GitHub OIDC, and DNS/HTTP verification. The same area includes namespace ownership, which bears directly on who controls a name, along with moderation tooling and community-driven flagging for entries that cause problems. Diego can publish by way of one of those authentication flows, and the Registry Working Group is the body responsible for how these mechanisms work.